**The Retriever constructor**

`Retriever.__init__`, in the Python multi-index RAG (retrieval-augmented generation) pipeline from Claude Academy's Building with the Claude API course, accepts any number of search indexes through `*indexes`, each typed as `SearchIndex`, the protocol that all indexes implement. It saves them as a list in `self._indexes`. Passing no index raises a `ValueError` with the message "At least one index must be provided".

```python
class Retriever:
    def __init__(self, *indexes: SearchIndex):
        if len(indexes) == 0:
            raise ValueError("At least one index must be provided")
        self._indexes = list(indexes)
```